**Lowering effort does not unlock disabled thinking on Opus 5.6, Sonnet 5.6 or Opus 5.5**

A developer whose attempt to switch thinking off drew a 400 might retry with a lower `output_config.effort`. With Claude Opus 5.6, Claude Sonnet 5.6 or Claude Opus 5.5, the retry fails too, since the Claude API rejects `thinking: { type: "disabled" }` on these models whatever the effort. Capping the thinking with a token budget brings the same 400. Thinking cannot be turned off on the three models, so the request should drop the `thinking` field or set it to `{ type: "adaptive" }`, which means the same thing.